# Reading a first-session script line by line

The Python script below uses Claude Managed Agents (beta) on the Claude API. It targets a self-hosted environment, a work queue served by a worker process on your own host. The script runs on your own machine with a Claude API key, and `agent_id` and `environment_id` hold IDs you already have.

```python
client = anthropic.Anthropic()

session = client.beta.sessions.create(
    agent=agent_id,
    environment_id=environment_id,
)

client.beta.sessions.events.send(
    session.id,
    events=[
        {
            "type": "user.message",
            "content": [
                {
                    "type": "text",
                    "text": 'Write the output of "uname -a" to hello.txt in your working directory.',
                },
            ],
        },
    ],
)
```

**The `create` call** pairs an agent with an environment. It doesn't need a running worker. The new session waits in the environment's queue until a worker claims it, and with no worker connected it remains queued and does not fail.

**The `send` call** gives the session its task as a `user.message` event that holds one text block.

**The task text** is picked for what it reveals. `uname -a` describes the kernel of whichever machine runs it, so the resulting file is evidence of where the tool call executed. On the worker host, read the file from the directory that the `ant` worker was started in:

```bash
cat /workspace/hello.txt    # Linux, worker started with --workdir /workspace
cat ~/workspace/hello.txt   # macOS, worker started with --workdir ~/workspace
```

Contents that match the worker host's kernel show that the agent's tools ran there.

**What the script leaves out** is any view of progress, because it sends the task and ends. To follow the agent's work in real time, use the session event stream, which is available for sessions on self-hosted environments too.